**Lab exercise: from a route key to a hostname in an MCP tunnel**

*Goal:* see how Anthropic's MCP tunnel Helm chart turns routes into addresses that Claude can reach. MCP tunnels on Claude Platform are in research preview.

*Requirements:* a Kubernetes cluster that you can deploy to with `helm` and `kubectl`, with outbound access to `api.anthropic.com` (443 TCP) and to the tunnel edge (7844 TCP and UDP). Every server named in a route has to be running and reachable from the cluster.

**Part 1: run an upstream.** With no MCP server of your own, deploy the sample `hello-mcp` Deployment and Service (port 9000) in namespace `mcp-tunnel`. The Deployment runs this Python program:

```python
from mcp.server import MCPServer

mcp = MCPServer("hello-server")


@mcp.tool()
def hello(name: str = "world") -> str:
    """Say hello to someone."""
    return f"Hello, {name}!"


if __name__ == "__main__":
    mcp.run(transport="streamable-http", host="0.0.0.0", port=9000, stateless_http=True)
```

**Part 2: get a values file.**

```bash
helm show values \
  oci://us-docker.pkg.dev/anthropic-public-registry/charts/mcp-tunnel \
  --version 2.1.0 > values.yaml
```

**Part 3: route to the sample.**

```yaml
gateway:
  config:
    routes:
      echo: http://hello-mcp:9000
```

**Part 4: predict the hostnames.** Suppose the routes were instead `docs: http://docs-mcp.internal:8080` and `search: http://search-mcp.internal:8080`. Where does Claude find each server?

*Answer:* at `docs.<your-tunnel-domain>` and `search.<your-tunnel-domain>`. The key on the left becomes a subdomain of the tunnel domain, and the URL on the right is the upstream address that the cluster reaches. By the same rule, the sample appears at `echo.<your-tunnel-domain>`, and neither `hello-mcp` nor `hello-server` shows up in the hostname.